A developer of a recipe-planning service routes Claude API calls through a company proxy. One request works when sent directly but returns a 400 error through the proxy. Comparing the two, he sees that the proxy strips headers it doesn't recognize while forwarding the JSON body intact.

The body contains `thinking.block_binding`, the setting that callers need in order to choose `"drop_block"` on Claude models with preserved thinking. That setting goes with a beta, `thinking-binding-controls-2026-08-01`, sent in the `anthropic-beta` header. When a proxy or gateway removes the beta header but still forwards the setting, the request gets a 400 error.

The fix belongs in the proxy, which should let this header through as the caller sent it, together with `thinking.block_binding`:

```
anthropic-beta: thinking-binding-controls-2026-08-01
```